A freelance developer has been hired to pull meeting numbers for a client and wants to know what access to ask for before the kickoff call. The Zoom plugin's usage-reporting guide, in Anthropic's knowledge-work-plugins repository, states two prerequisites for Zoom's reporting APIs. The account must be an admin or owner account, and the `report:read` scope is required. A scope is a named permission granted to an app's access. He therefore asks the client for both. The guide's sample requests send the access token in an `Authorization` header with the `Bearer` prefix, as in this quick-start call:

```bash
curl -X GET "https://api.zoom.us/v2/report/meetings/{meetingId}/participants" \
  -H "Authorization: Bearer {accessToken}"
```

He replaces `{accessToken}` with the token and `{meetingId}` with the meeting he wants to inspect.